**Using per-message effort to cut latency**

Per-message effort, in beta on the Claude API for Claude 5.5 models with adaptive thinking, shortens conversations when routine turns run at low effort and only demanding turns are raised. The raise is a system message:

```json
{"role": "system", "content": [], "output_config": {"effort": "high"}}
```

In production, something must pick which turns get the higher level, such as the task type or a classifier. Savings depend on the mix of easy and hard turns, so measure them on your own conversations. Haiku 5.5 with thinking off and Sonnet 5.5 with `between_tools` can't use this form.